**A `user.message` that continues runs after an interrupt**

`user.message` resumes work on workflow runs after a `user.interrupt` in Claude Managed Agents (beta): ask the agent to continue its runs, since they might be waiting for exactly this message. Workflow runs are background executions of multi-agent programs the agent wrote. When the session is `idle` with `budget_reached`, raise or remove the budget before sending. That change resumes runs paused by the budget, except those the interrupt paused as well. Python SDK:

```python
client.beta.sessions.events.send(
    session_id,
    events=[
        {
            "type": "user.message",
            "content": [{"type": "text", "text": "Continue your workflow runs."}],
        },
    ],
)
```